**Decision guide: identifying the remote machine behind a Claude Desktop SSH session**

A Claude Desktop SSH session runs Claude Code on a remote machine. Two methods make that machine visible in OpenTelemetry data, and the choice depends on where the name has to appear.

*Option 1: `OTEL_RESOURCE_INCLUDE_HOST=1`.* This fits when a name in the resource block is enough, because `host.name` appears only there and not on metric datapoints. The setting is meant to deliver `host.name` and `host.id`. It belongs on the remote machine, in the managed settings file that the session reads, inside the `env` block that turns telemetry on. The copy of Claude Code that the session runs must be v2.1.326 or later.

*Option 2: a custom attribute.* Pick this when the machine name is needed on metric datapoints. On every remote machine, add `OTEL_RESOURCE_ATTRIBUTES` to the same telemetry `env` block in the managed settings file. Here the machine is named `build-7`:

```json
{
  "env": {
    "CLAUDE_CODE_ENABLE_TELEMETRY": "1",
    "OTEL_METRICS_EXPORTER": "otlp",
    "OTEL_LOGS_EXPORTER": "otlp",
    "OTEL_EXPORTER_OTLP_PROTOCOL": "grpc",
    "OTEL_EXPORTER_OTLP_ENDPOINT": "http://collector.example.com:4317",
    "OTEL_RESOURCE_ATTRIBUTES": "host.name=build-7"
  }
}
```

With this file, `host.name` arrives in the resource block and, by default, on metric datapoints and events. Both Desktop SSH sessions and the Claude Code CLI on that machine send it.

The cost of the second option is per-machine editing. Claude Code doesn't expand the value, so `host.name=$(hostname)` reaches the backend as those literal characters. Each machine's file needs its own name written out.